**Why renaming a field took so many tokens**

The usage log for a fitness-tracker backend shows something odd. A routine field rename was finished early, yet the coding agent went on rereading its work, launching helper agents, and fixing a nearby bug nobody had mentioned. The team had set every job on Claude Sonnet 5.5 to `xhigh` effort.

Effort governs how much the model thinks, and at `xhigh` and `max` Claude Sonnet 5.5 is especially thorough. After completing a task, it can start its own rounds of review and verification, sometimes using subagents if the harness (the software that runs the agent) provides them. It can also make related fixes that it noticed along the way. All of this takes more time and tokens.

For renames, dependency bumps, and similar routine work, the team should run at `high` effort or below, where this behavior is rare.